Two Claude API requests sent from the same cloud sandbox with the same key can have different outcomes, and a single request can pass or fail according to whose key it carries. With a key from the organization running the session, for instance, deleting a memory store fails while reading a session is unaffected. This pattern comes from the limited-sandbox restrictions in Claude Managed Agents (beta), which apply under `limited` networking and depend on both the call's action and the key's owning Claude organization.